# Troubleshooting: hook alerts that don't arrive from a Claude Desktop SSH host

Hooks are commands that the Claude Code engine runs on the host of a Claude Desktop SSH remote session.

**No alert ever arrives.** Check the file and the timing. A single user's hooks belong in that SSH user's `~/.claude/settings.json` on the host, added before the session starts. The `hooks` key should have this shape, with the real script path in place of `/path/to/alert-user.sh`:

```json
{"hooks": {
  "Notification": [{"matcher": "permission_prompt",
    "hooks": [{"type": "command", "command": "/path/to/alert-user.sh"}]}],
  "Stop": [{"hooks": [{"type": "command", "command": "/path/to/alert-user.sh"}]}],
  "StopFailure": [{"hooks": [{"type": "command", "command": "/path/to/alert-user.sh"}]}]
}}
```

To verify, have the user start a remote session and send a message. The script runs once Claude finishes responding.

**The test passes, but a disconnected session stays silent.** A tool call may be waiting for Claude Desktop's own check, for example a tool that `builtinToolPolicy` sets to `ask` by its bare name, such as `Bash`. The `Notification` hook doesn't run for such a call. Every wait of this kind also postpones the `Stop` hook, by up to a week for a tool set to `ask` (the wait is 10 minutes before Claude Desktop 6.6395.0). Have the user keep the device awake and connected for tasks that depend on these calls.

**Only one account gets alerts.** To reach every user of the host, move the hooks into the host's Claude Code managed settings, `/etc/claude-code/managed-settings.json` on Linux.

**Claude Desktop's policy stopped applying after that move.** This is the default. Managed settings on the host replace the policy that Claude Desktop supplies, even when hooks are all they contain. Set `parentSettingsBehavior` to `"merge"` so that Claude Desktop's policy still applies, layered under the host's own policy.